**One status code, two unrelated problems**

A follow-up turn to a conversation held by the Claude Messages API comes back as HTTP 404. Either the model name is unknown, or the server cannot pick the conversation up again. Resending the whole history is the recovery for the second case only, so look inside the error before doing it:

```
error.details.error_code == "thread_not_found"
```

A match means the message thread (beta) could not be continued, though the API does not say why. The unknown-model 404 has nothing to do with the thread.